A tenants' association volunteer, Gwen, has to get through a forty-page building maintenance proposal before tonight's meeting. She has read the first section three times, and her highlighter has marked almost every line without making anything clearer.

She can work through it with Claude's voice mode, the feature where she speaks and Claude speaks back. Gwen adds the document to the conversation and then asks her way through it aloud.

A useful path starts with what the document says: "What does this propose for the roof?" From there she can move to what is missing: "Is there anything it leaves out about timing?" Finally she can explore where she would push back at the meeting. Because voice mode allows interruptions, she can stop Claude mid-sentence if it drifts away from the part she cares about.